**Q: Our proxy filters by URL path. I allowed exactly `/v1/messages` on `api.anthropic.com` for Claude Code. Is an exact match enough?**

Use a prefix match instead. Claude Code can also send model requests to paths under `/v1/messages/`, so a proxy that allows or inspects model requests by URL path should match the `/v1/messages` prefix.

Model traffic is also only part of what Claude Code sends to `api.anthropic.com`. The host serves Claude API requests, the domain safety check for the WebFetch tool, feature flag fetches, and telemetry event logging. On Amazon Bedrock, Google Cloud's Agent Platform, Microsoft Foundry, or a signed-in Claude apps gateway session, model traffic goes elsewhere, but WebFetch still calls this host for its check unless `skipWebFetchPreflight: true` is set.